**Product brief: a chat window that stays usable during a deploy**

*Goal.* Users of our deploy assistant can't ask it anything for the minutes that its deploy tool takes. We want them to keep chatting.

*Approach.* Claude Managed Agents (beta, header `managed-agents-2026-04-01`) has async tools: the agent issues tool calls from short scripts of its own writing and can respond to messages before those calls return.

*Dependencies.* An agent whose model supports async tools (and a supported model on any predefined agent listed for subagents or workflows), an agent environment, and the latest version of the SDK or the CLI.

*Target experience.* In one valid sequence, the stream delivers `agent.custom_tool_use` for the deploy (event ID `E1`), then `session.status_idle` with `requires_action` and `event_ids: [E1]`, then `session.status_running`. The user's request for a release note appears as `user.message`, and the draft as `agent.message`. A second idle event lists `E1`, followed by `session.status_running`, our `user.custom_tool_result` for `E1`, an `agent.message` reporting the outcome, and a final idle event with `end_turn`.

*Interface rules.*

1. Render messages in the order in which they arrive. Other event orders are also correct, so the draft may come after the deploy's result.
2. Label an approval prompt as applying to a single call. While that call waits on us, the agent's other work continues, so wording such as "agent paused" would mislead users.
3. Ship a handler for each of the agent's custom tools and a prompt for any call that can need confirmation.